**I saw the computer-use-best-practices quickstart has an advisor tool. I assume everyone's meant to turn it on?**

No. The README of this claude-quickstarts demo labels the advisor tool experimental and says it "is not a general recommendation". It asks you to try the tool on your own workload and judge whether the quality gain justifies the extra cost and latency.

The tool lets the executor model, the one carrying out the task, consult a more capable advisor model (Opus by default) for strategic guidance mid-generation. It is off by default. To enable it, set the environment variable `CU_ENABLE_ADVISOR_TOOL=true` or put this in `config.toml`:

```toml
enable_advisor_tool = true
```

It is a first-party-only beta feature, so enabling it with Vertex or Bedrock raises a `ValueError` at startup.